`alwaysLoad: true` keeps a custom tool's full schema in the initial prompt in the TypeScript Claude Agent SDK. Without it, tool search, which is on by default, defers SDK MCP tools so that Claude sees only their names in a compact list and loads schemas on demand. The setting is accepted in the `extras` argument of `tool()` and in the options of `createSdkMcpServer()`. The example uses the second location, with `getTemperature` as a tool defined through `tool()`:

```typescript
import { createSdkMcpServer } from "@anthropic-ai/claude-agent-sdk";

const weatherServer = createSdkMcpServer({
  name: "weather",
  version: "1.0.0",
  tools: [getTemperature],
  alwaysLoad: true
});
```